**Q: I'm fairly new to this, and I assumed the LSEG Connector for Claude just fetches prices for you to read. Is that all it does?**

No, its Claude marketplace listing claims more than price lookup. According to that listing, the LSEG (London Stock Exchange Group) Connector brings three things directly into conversational AI workflows: institutional-grade market data, analytics and valuation tools. The listing then names what users can do with them through natural language interactions. They can access deep market insights, perform complex calculations and analyze financial instruments. Data retrieval is one part of the description, alongside calculation and valuation, and the stated way of working is to ask in ordinary language within a conversation.